**Feature Risk Assessment in the Product Counsel Plugin**

Anthropic's claude-for-legal GitHub repository includes the Product Counsel plugin (`product-legal`), which handles legal work around product launches. One of its skills, `feature-risk-assessment`, takes over when the plugin's launch review turns up an issue that needs more than a line item. It produces a standalone assessment of one feature or product area and works through four questions: what could go wrong, how likely that is, how bad it would be, and what mitigates it. Like every output of the plugin, the result is a draft for attorney review and not a legal conclusion.

The skill defines itself by contrast: "The launch review is broad. This is deep." It also says that most launches never need it. It is reserved for the 10% where "PIA done, shipped" (a finished privacy document, then release) is not the right level of scrutiny. A novel AI feature, a children's product, or something a regulator is actively looking at are its examples.

An assessment has six parts:

1. What we're assessing: one paragraph on what the feature does, what is new about it, and why it was escalated
2. The risks
3. Regulatory landscape, if relevant
4. Precedent, if any
5. Options
6. Recommendation

One step remains before the document is final. The skill compares its conclusions with the Risk calibration section of `~/.claude/plugins/config/claude-for-legal/product-legal/CLAUDE.md`, the practice profile that records the company's regulatory posture, litigation history and risk appetite. The check asks whether the assessment fits this particular company or is merely generic. Ratings can shift as a result: a risk that is "High" at a company under a consent decree might be "Medium" at a company that is not.